A participant's pregnancy is confirmed the day before her next scheduled dose. The trial pharmacist asks whether to prepare it, and the study nurse asks how long the team stays in touch.

In protocols generated by Anthropic's clinical-trial-protocol skill, the study intervention is discontinued immediately upon pregnancy confirmation and no further doses are administered, so the pharmacist prepares nothing. The team then follows the pregnancy to its outcome: live birth, miscarriage, elective termination, ectopic pregnancy or stillbirth. The outcome report includes complications and birth defects, if any. A male participant's partner's pregnancy is also followed to outcome.

Information on infant health at birth is obtained only if the participant consents. If a pregnancy registry exists for the intervention, she is given information about it and encouraged to join, but participation is voluntary. The skill's output is a preliminary protocol and is not medical advice.